Printing Claude's reasoning summary separately from its answer takes one request and one loop in the Python SDK. The request to `claude-opus-5-6` on the Claude Messages API asks for adaptive thinking, where Claude decides how much to reason, with `display` set to `"summarized"`. The summary is then found in `block.thinking` and the answer in `block.text`, and `block.type` identifies which of the two each item of `response.content` is.

```python
client = anthropic.Anthropic()

response = client.messages.create(
    model="claude-opus-5-6",
    max_tokens=16000,
    thinking={"type": "adaptive", "display": "summarized"},
    messages=[{"role": "user", "content": "Is 391 a prime number?"}],
)

for block in response.content:
    if block.type == "thinking":
        print("Summary:", block.thinking)
    elif block.type == "text":
        print("Reply:", block.text)
```